`/status` reveals which authentication method Claude Code is currently using, which makes it the first step when `/mcp` leaves out a claude.ai connector (an MCP server you added in claude.ai). Connectors load only under a claude.ai subscription login. If something else is active, unset the environment variable responsible, delete the `apiKeyHelper` setting, or switch off the Anthropic profile, and then sign in and choose your claude.ai account.

```text
/status
/login
```